**Q: How do I know a pending custom tool call in Claude Managed Agents is dead before I execute it?**

Look for two signs in the session's events. The first is a result for that call that your client didn't send. The second is that the thread the call belongs to has terminated. Either one shows that the call has closed.

Custom tools run in your application, so skipping closed calls is your client's job: if a call closed before you ran the tool, don't run it. One way this happens is an interrupt that closes the call while someone is still approving it. Make the same check after reconnecting to a paused session, before you execute any call you find waiting there.